Token-threshold compaction in the Claude SDK tool runner (beta) has the API summarize the conversation when it reaches a token threshold that you can set. On later requests the runner sends that summary back automatically, which lets the task continue beyond the context window. Setup has two parts. Add an entry of type `compact_20260112` to the `edits` array of the runner's `context_management` request parameter, and create the runner with the `compact-2026-01-12` beta. The runner doesn't add that beta for you.